**Starting one async job and finishing another in the same reply**

Picture a response that begins a new export call while a server tool or MCP connector call has no result yet, just as an older async call completes. The Claude Messages API lets a single `user` message cover both: a running result as the export's first result, plus the older call's late result. Should the response also call the wait tool, don't hold that call. These rules apply when the response's `stop_reason` is `tool_use`.